**Command or custom resource: two routes to a SPIRE entry**

To give a Claude API workload its SPIRE registration entry (the mapping from runtime selectors to a SPIFFE ID), you can either issue a command or declare a resource. The command form passes the ID, a parent and selectors:

```bash
spire-server entry create -spiffeID <id> -parentID <id> -selector <selector>
```

The declarative form has a precondition: the cluster must be running spire-controller-manager. Where it is, entries can be declared without calling `spire-server` directly, through the custom resource named `ClusterSPIFFEID`.